`GET /v1/organizations/spend_limit_increase_requests` does not return every request ever filed. This Spend Limits API endpoint lists members' requests for a higher spend limit, and it excludes any request whose requester is no longer a member of the organization. The API is available to Claude Enterprise organizations only, and the list call needs an Enterprise Admin API key with the `read:spend_limits` scope.